Every Monday a platform engineer opens a notebook and clicks through cells to review a repository, and she wants cron to take over. The Claude Cookbook's scheduled repository reviewer, a Python Claude Agent SDK recipe, includes a companion script for this, `scheduled_review.py`, beside its notebook.

On a schedule, each review cycle is one invocation of that script. It runs from its own service directory, such as `/srv/reviewer`, and takes the repository to review as its argument. It carries the same output schemas and reply readers as the notebook.

She should read the script once before scheduling it. The service directory belongs outside the reviewed repository, and the script refuses at startup when either directory sits inside the other. The service directory also carries its own virtual environment, using Python 3.11 or later with `claude-agent-sdk>=0.2.140` installed.